**One answer from Claude, three API calls. How does that get charged?**

*Hi! Our cost dashboard assumes that each assistant turn equals exactly one request. After we switched on resumption, that stopped adding up.*

Your dashboard needs a different model. With Resumable Messages, a beta feature of the Claude API, a single turn can consist of several requests: the first one plus the resuming requests that carry a resumption token. The feature has its own pricing rules for how the requests of a turn are billed, so base your estimates on those rules.

Count retries too. The API bills each retry that it serves, for example when you resend a resuming request with the same token after a 429 or 5xx error, and a retry can run server tools again.